**Q: Our team uses Claude Console. Can we pull a report of which Claude Academy courses our people are taking?**

Not from a Claude Console organization. The Claude API has a beta endpoint for this, List Academy Enrollments (`GET /v1/organizations/academy/enrollments`), but only Claude Enterprise organizations can use it. Claude Platform (Claude Console) organizations are excluded, and so are organizations that have HIPAA readiness enabled.

For an eligible Claude Enterprise organization, the endpoint returns the Academy Enrollments of its members. One enrollment describes one member's progress in one Claude Academy course. The call requires an Admin API key with the `read:academy` scope:

```bash
curl https://api.anthropic.com/v1/organizations/academy/enrollments \
    -H 'anthropic-version: 2026-10-21' \
    -H "Authorization: Bearer $ANTHROPIC_API_KEY"
```